**`jwks` and neighboring fields on a federation issuer**

`jwks` is a nested object on the issuer in the example response of the Claude API's List Federation Issuers endpoint (`GET /v1/organizations/federation_issuers`). There it has `type` `"discovery"` along with `ca_cert_pem` and `discovery_base`. Outside `jwks`, at the issuer's own level, are `check_jti`, `max_jwt_lifetime_seconds` and `jwks_polling_disabled_at`. The excerpt shows only these fields, with sample values:

```json
{
  "check_jti": true,
  "jwks": {
    "type": "discovery",
    "ca_cert_pem": "ca_cert_pem",
    "discovery_base": "discovery_base"
  },
  "jwks_polling_disabled_at": "2019-12-27T18:11:19.117Z",
  "max_jwt_lifetime_seconds": 0
}
```